**Foundry key options in each Anthropic SDK**

Foundry key options put the API key in `X-Api-Key`, even in the SDK releases for Claude API version `2026-10-21`, where the standard clients use `Authorization: Bearer`. The names to recognize are:

- Python: `AnthropicFoundry`
- TypeScript: `apiKey` in `@anthropic-ai/foundry-sdk`
- C#: `AnthropicFoundryApiKeyCredentials`
- Go: `APIKey` in `foundry.ClientConfig`, or `ANTHROPIC_FOUNDRY_API_KEY`
- Java: `apiKey` on the `FoundryBackend` builder
- PHP: `Anthropic\Foundry\Client`
- Ruby: `Anthropic::FoundryClient`